**I run Claude Code in auto mode most of the day. When Claude hands work to a subagent, does anything still check what it does, or is it unsupervised until it reports back?**

It is still checked. Auto mode uses a background classifier, and that classifier evaluates the subagent's tool calls against the same block and allow rules your main conversation has.

A second check happens at the end. Once a subagent that Claude launched through the Agent tool is done, the classifier looks over both its work and its final report, and only then is the report delivered. Agent team teammates are the exception: this end-of-task review does not run for them. The subagent's own `permissionMode` doesn't alter any of this, since Claude Code ignores that field while the main conversation is in auto mode.